Adding `REPL` to `disabledBuiltinTools` covered Claude Desktop deployments with a third-party provider, while `CLAUDE_CODE_EXPERIMENTAL_CODE_MODE` set to `0` in Claude Code managed settings covered people who sign in with a Claude account and reached the terminal as well. An organization with both kinds had to deploy the two, ahead of the update. According to an announcement on 2026-12-02, these settings kept off an experimental, opt-in feature then on its way to the Code tab: Code Mode.